**The Cloudinary MCP server for Claude has over twenty tools, correct?**

Correct. The Claude marketplace listing for the Cloudinary Asset Management MCP Server names 23 tools. Judged by their names, they fall into several groups. Uploading and editing assets is represented by tools such as `upload-asset` and `asset-update`, while listing and search include `list-images` and `search-assets`. Folder tools include `create-folder`, and relations between assets are handled by `create-asset-relations` and `delete-asset-relations`. Archives and backups appear as `generate-archive` and `download-asset-backup`. The set also has `get-usage-details` for usage details and `transform-asset` for transformations.